**Can I tell Claude Code "don't stop until this is done" so I don't have to type "continue" after every turn?**

The `/goal` command was built for that. It arrived in Claude Code 2.1.139 on May 11, 2026. You give `/goal` a completion condition, and Claude keeps working across turns until that condition is met. At release it worked in three places: interactive mode, `-p` runs, and Remote Control. While Claude worked toward the goal, an overlay panel showed live figures for elapsed time, number of turns, and tokens, so you could watch how long the work was taking and how much it was consuming.